**Moving a refused Claude Haiku 5.5 request to Claude Sonnet 5.5**

Swapping the model ID is only the first edit when you resend a declined request yourself. A Claude Haiku 5.5 request may force tool use, and Claude Sonnet 5.5 would reject that. The effort level has to be one the new model offers, async tools require its support, and the ID must be the one your platform uses. A retry gets no leniency, because the fallback model applies its normal validation to fields such as `model` and `output_config.effort`.